**Pre-release checklist for an API application on Claude Opus 5.6**

Go through these items before an application that calls the Claude API directly ships on `claude-opus-5-6`.

- [ ] **Prompts carried over, not rewritten.** The prompts that ran on Claude Opus 5.5 are still in place. Each edit answers a behavior that someone observed and that the Claude Opus 5.6 prompting guide describes. If the prompts date from a model older than Claude Opus 5.5, the team has read the Claude Opus 5.5 prompting guide first.
- [ ] **Edits made in the right place.** The Claude Opus 5.6 patterns went into the application's own prompts. Claude Code doesn't need them, because it builds its own requests and prompts. It can, however, do the editing on the application's prompts when given this command:

```text
/claude-api update my prompts for claude-opus-5-6 using https://platform.claude.com/docs/en/build-with-claude/prompt-engineering/prompting-claude-opus-5-6. Only fix behavior that I confirm.
```

- [ ] **Agentic coding settings at their starting values.** Effort is `medium` (the default), `max_tokens` is 128,000, and the response is streamed.
- [ ] **Effort spelled correctly for the SDK.** Effort is the main control for how much Claude Opus 5.6 thinks. It is `output_config.effort` in the API, `outputConfig.effort` in Java and PHP, and `OutputConfig.Effort` in C# and Go.
- [ ] **System messages after tool results verified.** Someone has confirmed that Claude Opus 5.6 acts on any system message the application sends right after tool results. Where the model ignores such a message, the message now opens with an introductory line.